**We're taking a TypeScript service built on Claude Managed Agents to production. Should provisioning of agents and environments live in app code or somewhere else?**

The recommended approach keeps it out of app code. Define your agents and environments as version-controlled files and sync them with the `ant apply` CLI command.

That divides responsibility in two. The CLI owns the control plane, meaning creating and updating agents and environments. Your application owns the data plane, meaning it starts sessions with `client.beta.sessions.create` using the stored agent ID.

In-code creation with `client.beta.agents.create` and `client.beta.environments.create` is available for cases where you must provision programmatically. If you go that way, run the agent creation call during setup rather than on each request, because agents persist and are referenced by ID.